**What `notifications/tasks` carries in the MCP Tasks Extension**

`notifications/tasks` delivers a complete `DetailedTask`, the task object for the current status, in the Model Context Protocol (MCP) Tasks Extension (SEP-2663, created 2026-04-27). The content is identical to what `tasks/get` would have returned at that moment. This example reports a completed task, final `result` included:

```json
{
  "jsonrpc": "2.0",
  "method": "notifications/tasks",
  "params": {
    "taskId": "786512e2-9e0d-44bd-8f29-789f320fe840",
    "status": "completed",
    "createdAt": "2025-11-25T10:30:00Z",
    "lastUpdatedAt": "2025-11-25T10:50:00Z",
    "ttlMs": 60000,
    "pollIntervalMs": 5000,
    "result": {
      "content": [
        {
          "type": "text",
          "text": "Operation completed successfully."
        }
      ],
      "isError": false
    }
  }
}
```